The motor carrier data behind FlitIQ's web and iOS apps is also reachable from a Claude conversation. The FlitIQ marketplace listing says Claude gets "the same data the FlitIQ web and iOS apps use," and the connection is made through an MCP plugin named FlitIQ — FMCSA Carrier Intelligence, available to Pro and Team subscribers.